**`/etc/mcp-gateway/config.yaml`**

`/etc/mcp-gateway/config.yaml` is the path inside the `mcp-proxy` container where the proxy's configuration is mounted. In the programmatic-access Docker Compose deployment of MCP tunnels on Claude Platform (research preview), its host-side counterpart is `./config/mcp-proxy.yaml`. The two file names differ, so the mapping should be copied exactly. A second volume exposes `./data` at `/data`. Both lines end in `:ro`, which makes them read-only.

```yaml
volumes:
  - ./config/mcp-proxy.yaml:/etc/mcp-gateway/config.yaml:ro
  - ./data:/data:ro
```